Halfway through setting up Anthropic's road trip planner quickstart, a freelance developer sees the script stop with an error. Some pieces were made and some were not, and she wonders whether she has to clean up by hand and start over.

She can simply run it again:

```bash
./agents/setup.sh
```

The script uses `ant apply`, which writes each resource into the lockfile `claude-lock.json` as soon as that resource exists. A run that fails partway therefore picks up where it stopped.

The same command has a second use once a full run has succeeded. If she edits the files that define the vault, the environment or either of the two agents (planner and reviewer), re-running setup applies those edits from the files.